`period_days` on Claude Code's `claude_code.retention_sweep` OpenTelemetry event (v2.1.227 or later) is the retention period, in days, that the cleanup sweep started with. It comes from `cleanupPeriodDays` in the merged settings, including any change made by a `settings.read` hook, and is `30` if the key ends up unset. On skipped events it holds the value the sweep would have used, worked out from the settings sources Claude Code was able to read. The companion attribute `used_default` is `"true"` when `period_days` fell back to `30` and `"false"` in all other cases.